**Q: Some things in Claude have a "beta" tag and others say "research preview." Are those just two words for the same thing?**

They overlap, but they aren't synonyms. Anthropic releases some Claude features under one of these two labels ahead of general availability, and either label tells you that the feature is still evolving. The difference is the stage of development. Research preview marks an earlier stage, where you are getting a first look at something Anthropic is exploring. Beta marks a later stage, where the feature is stable enough for regular use but is still being refined. Read both tags as "not yet generally available," then use the specific wording to judge how far along the feature is.